**`messages[0]` works fine on tool call frames. Any reason to change it?**

Yes: use the last entry. In Inference hooks (Claude Enterprise only), a tool call frame's `messages` currently holds a single item, the `assistant` message Claude just produced. It contains any `text` blocks plus one `tool_use` block per listed call, in the order the model produced them. Earlier turns are absent because the prompt frame sent before that model call already carried them.

The protocol may later add earlier messages ahead of that one, and index 0 would then point at the wrong message. In Python:

```python
latest = frame["messages"][-1]
calls = [b for b in latest["content"] if b["type"] == "tool_use"]
```